Trimming a request body in a wedding-planning assistant, a developer spots two fields that don't resemble ordinary OAuth parameters and asks whether they can go. The request is the one that begins a planning agency's approval to pay for its own Claude usage.

Both should stay. In the pushed authorization request, the POST from your back end to `https://auth.claude.com/v1/oauth/par`, these two fields are what mark it as a Linked billing request:

```json
"connection_type": "organization_shared",
"connection_auth_target": "platform"
```

Linked billing is the Claude Platform OAuth beta in which a customer approves your app once, connecting their Claude organization to one of your user profiles so that your back end can bill Claude API requests to it. The two fields are sent alongside the others in the body, including `scope` set to `billing:attribution` and the agency's `user_profile_id`.